An engineering lead at a recruiting company has to explain on a whiteboard how interviews will run inside their candidate portal. She needs the order of steps from page load to a live call.

For Zoom Meeting SDK Component View, the embeddable option of the Zoom Meeting SDK for Web, the `zoom-meeting-sdk-web` skill in the partner-built Zoom plugin gives this minimal architecture:

```text
Browser page
  -> fetch Meeting SDK signature from backend
  -> ZoomMtgEmbedded.createClient()
  -> client.init({ zoomAppRoot })
  -> client.join({ signature, sdkKey, meetingNumber, userName, password })
  -> apply layout/style/customize options around the embedded meeting container
```

The browser first obtains a signature from the company's backend, because `client.join()` takes it as an argument. It then creates a client, initializes it against a root element, joins with the meeting details, and shapes the layout, style and customize options around the container holding the meeting.